**What to test-run during a Claude Fable 5.2 migration**

*My quick smoke tests all pass on Claude Fable 5.2. Anything else I should run before calling the migration done, and what am I watching for?*

Run the longest agentic tasks you have, and keep notes on five behaviors. Mark each place where Claude Fable 5.2:

- stops early, ending a turn before the work is finished;
- asks for an approval it doesn't need;
- goes quiet during a long turn;
- delegates more than the task calls for;
- adds to existing code where you wanted that code restructured.

This step comes after setting `effort` and reviewing the prompts and harness text you carried over. Your notes then determine which prompt fixes to try.